A health reporter is checking a draft about a new treatment. His editor has left a note in the margin: if Claude is going to pull study information through an add-on, whose data is it, and does it cover only American research?

The listing for the Clinical Trials Connector on claude.com answers both questions. The connector gives Claude access to ClinicalTrials.gov, which the listing describes as "the NIH/NLM registry of FDA-regulated clinical studies conducted worldwide." By that description, the registry is associated with the NIH and NLM, the studies in it are those regulated by the FDA, and their geographic reach is worldwide, so it is not limited to studies run in the United States. The reporter can pass that wording to his editor, attributing it to the Clinical Trials Connector listing.